**I'd rather not set up the daemon script for the Claude Code Migration Kit's survey build. Can I run the builds myself and pass the output along?**

You can. The prompt `prompts/05-survey-build.md` offers a zero-setup fallback to its preferred `scripts/build_daemon.sh`: you run this yourself each round.

```
[build command] 2>&1 | tee migration/build-output-rN.txt
```

That produces the same numbered files under the same contract, so fixer agents still read the output and never touch the compiler. Weigh how many rounds you expect first. The prompt reports that an earlier migration run, Run 3, did this step with the human relaying every build by hand, and it calls that "fine for 2 rounds, not for 50."